Competing effort caps in Claude Code resolve downward. If managed settings cap the effort level, meaning how deeply Claude reasons, at `"high"` and a project file caps it at `"medium"`, the cap is `"medium"`. An organization's separate effort limit for a model is compared in the same way, and the lower cap wins. The key behind these caps is `maxEffortLevel` (v2.1.267 or later). User, project, local and managed files all accept it, and managed settings are the place to enforce it across an organization.